If a person can't view a SharePoint file or a mailbox in Microsoft 365, Claude can't reach it for that person either. Claude works as the individual connected user, within that user's existing access. By default it can only read, and sending, creating, or updating content requires that write tools be enabled. The Microsoft 365 connector behaves this way for work and school accounts because it uses delegated permissions.